An escape-room chain writes heist-themed puzzles with Claude Fable 5.2 and depends on a backup model answering whenever a prompt is declined. The plan for next season is to generate puzzles in overnight bulk jobs and perhaps move everything to a cloud provider's hosting.

Both moves affect that backup behavior. It comes from server-side refusal fallbacks, the beta `fallbacks` parameter of the Claude API Messages endpoint, which re-runs a request declined by safety classifiers on another model within the same call. The Batches API rejects the parameter, so batch processing cannot use it. It is also unavailable on Amazon Bedrock, Vertex AI and Microsoft Foundry, and it is not listed for Claude Platform on AWS.

Puzzles that need the rescue should keep going to `https://api.anthropic.com/v1/messages` with `"fallbacks": [{"model": "claude-opus-4-8"}]` and the header `anthropic-beta: server-side-fallback-2026-07-01`. Without fallbacks, a declined request simply stops.